A record label's lease on its server room ends in spring, and the link between Claude and its release-calendar tools runs on a machine in that room. The developer's draft plan is to tear everything down and build a brand-new link at the next site.

An MCP (Model Context Protocol) tunnel in Claude Enterprise can be moved instead. One tunnel can have several installs of the tunnel stack, each on its own cluster or host. The developer adds an install at the new site and then removes the old one, which leaves the tunnel and its connectors in place.

While both installs run, a request can arrive at either one. They need the same routes, the MCP servers must accept sessions that started through the other install, and the total stays at three tunnel clients or fewer.